**Two ways a changelog gets written: the anthropic-sdk-rust release rules compared**

The `CLAUDE.md` of anthropics/anthropic-sdk-rust describes two release setups, and which one applies depends on whether the file `.version-manifest.json` exists.

| | Manifest exists | Manifest doesn't exist |
|---|---|---|
| Changelog text comes from | Entry files in `.changelog/` | Commit subjects |
| Role of release automation | Moves each entry into `CHANGELOG.md` when it sets the version | Writes `CHANGELOG.md` and the version files |
| Manual edits | `CHANGELOG.md` is not edited by hand | An edit is overwritten or conflicts with the release PR |

**Entries.** With a manifest, every PR adds an entry or carries the `skip-changelog` label, and CI fails a PR that does neither. An entry is a new file under any name. Its first line is a Conventional Commits subject, which may be followed by a blank line and a Markdown body. A footer in that body has no effect, so only a `!` marks an entry as breaking.

**Versions.** In both setups release automation writes the version, and contributors don't edit it by hand. Where PRs add entries, a maintainer chooses the next version by adding `.changelog/version`. The file holds a single line, a version higher than the current one, such as `2.0.0`. A PR that adds only this file needs no entry.

**Several packages.** Where PRs add entries and the manifest lists more than one package, each package keeps its own `CHANGELOG.md` and `.changelog/`. A PR then adds an entry to every package that it changes. A release leaves out any package whose `.changelog/` holds no file. As a result, a change merged with `skip-changelog` ships only after another change has added an entry for that package.